Gunjan Patel, Director of Engineering at Palo Alto Networks, said in the company's Claude case study: "Software development lifecycle was designed before the AI era, and our CEO's hypothesis is that it's going to change." He expected that the current stages and complicated processes probably would not all remain. At the time, Patel and his team were mapping out how AI will reshape development processes that have stayed unchanged for decades.